**Can I give an agent a plain `http://` MCP URL in self-hosted Claude Managed Agents? It's all inside our own network anyway.**

Only if the host is a loopback address. In self-hosted Claude Managed Agents, the URL of a Model Context Protocol (MCP) server that you add to an agent with the MCP connector must use HTTPS, and a loopback host is the one exception. Being on your internal network doesn't lift the requirement, so a host such as `mcp.internal.example.com` needs an `https://` URL.

If your own certificate authority signed that internal host's certificate, save the authority's certificate as `ca.pem` and give it to your self-hosted server before you allow the host in `mcp.allowed_hostnames`.